Reading a course or tutorial in place, images included, depends on the app in use being able to display an interactive card. On such a card for a course, picking a lesson usually opens it in the same spot. Any other app falls back to the item's text plus its link. This is how items from Anthropic's learning site are delivered by the Claude Academy connector.